A session token, handed over on stdin by `on-work.sh`, is the only credential that `ant beta:worker run` holds in the claude-quickstarts openshell-policy architecture, and the worker's API access is confined to that Claude Managed Agents session's own routes. Alongside it are the agent's bash and file tools, whose rule proposals travel through `policy.local` to a supervisor with an L7 proxy (Landlock, seccomp, OCSF events). All of these live in the NVIDIA OpenShell sandbox that each session gets to itself.